**Reproducing the Claude API's resize result locally**

Matching the API's downscale takes three checks: each side, rounded up to a multiple of 28, stays within the edge limit, and the visual-token count stays within its maximum. For an image that fails, search for the widest size that passes, with height `max(round(w / aspect), 1)`, and handle portrait images by swapping sides. Rounding must send exact halves to the even neighbor in any language. The Python function `resized_size` does this, giving the pre-padding size. The call below uses standard-tier limits (models other than Claude 4.7 and later, which use 2576 and 4784).

```python
import math

def resized_size(width, height, max_edge, max_tokens):
    def fits(w, h):
        return (math.ceil(w / 28) * 28 <= max_edge and math.ceil(h / 28) * 28 <= max_edge
                and math.ceil(w / 28) * math.ceil(h / 28) <= max_tokens)
    if fits(width, height):
        return width, height
    if height > width:
        h, w = resized_size(height, width, max_edge, max_tokens)
        return w, h
    aspect = width / height
    lo, hi = 1, width
    while lo + 1 < hi:
        mid = (lo + hi) // 2
        if fits(mid, max(round(mid / aspect), 1)):
            lo = mid
        else:
            hi = mid
    return lo, max(round(lo / aspect), 1)

print(resized_size(1075, 1520, 1568, 1568))  # (924, 1307)
```